Teams using Claude Security (beta, Enterprise plans) choose one model themselves: the one behind each project's chat with Claude, selected from the models their organization allows. Scanning works differently. Findings are delivered without users interacting with the scanning model directly, and simpler jobs such as listing a project directory may go to other models where Mythos-class reasoning is unnecessary. The scans themselves run on a Claude Mythos model.